Chaining tool calls, where Claude calls one tool, receives the result, and then calls another, does not depend on any reasoning between the steps. Claude can run such a chain after thinking only at the beginning of its turn. What can differ is the placement of the thinking, either only up front or also after each result. That placement is what interleaved thinking affects, and tool chaining works regardless of whether the feature is in use.